The `url` field on a connector in the Claude Connectors API holds only the origin of the connector's URL, in the form scheme://host[:port]. The path and the query are never included. When the stored URL has no publishable origin, `url` is null. A connector is a remote MCP server an organization has added for its members, and the API is in beta for Claude Enterprise organizations only.